**Q: Product wants a small divider in our writing assistant wherever a different model picks up a streamed answer, plus a label for who answered. Feasible with the Claude API?**

Both are feasible when you stream with server-side fallback, the setup in which another model takes over a response on the server's side. The application can mark the point where the other model takes over, which is where your divider would go. It can also find the model that answered, which supplies your label. The Claude Platform example "Streaming a response with server-side fallback" covers the handover marker and the model lookup alongside showing text as it streams.